In the Claude Cookbook, the summarization recipe serves two purposes for legal work. It shows a fully implemented, code-based example of summarizing contracts with Claude. It also has a part devoted to summary indexed documents, an advanced retrieval-augmented generation (RAG) approach in which Claude summarizes each document and ranks the summaries against a query, and that part includes code. The recipe is at https://platform.claude.com/cookbook/capabilities-summarization-guide.